The long context pricing entries on Anthropic's Pricing page identify a case where a derived rate needs a second look. They cover Claude models whose prices change with prompt length. For such a model, a per-token rate obtained from the Usage and Cost Analytics API, by dividing `/v1/organizations/analytics/cost` amounts by `/v1/organizations/analytics/usage` token counts, should be compared with the Pricing page before it is used. Grouping both reads by `context_window`, where prices differ by it, is part of deriving the rate in the first place.